On her laptop, a data engineer lets an agent run her company's deployment tool by typing commands, and she wonders whether the same arrangement could power a phone app for colleagues. Anthropic's April 22, 2026 article "Building agents that reach production systems with MCP" describes this as the command-line interface (CLI) approach: the agent runs a command-line tool in a shell. It is fast, lightweight and reuses existing tooling, giving a thin common layer wherever a filesystem and a shell exist, such as local environments and sandboxed containers. The phone app is where it stops. CLIs hit hard limits on mobile, web or cloud-hosted platforms that expose no container, and auth depends on the CLI's own mechanism, usually a credential file on disk. Anthropic considers CLIs best suited to quick, permissive integrations in local environments.